simple-commands.md is an example file in the plugin-dev command-development skill, which teaches the creation of Claude Code slash commands. It holds 10 complete command examples. The categories it covers are code review commands, testing commands, deployment commands, documentation generators, Git integration commands, and analysis and research commands.